Months after launch, an esports league wants a second copy of its tournament-admin agent's logins for a staging setup. The developer who originally entered them has left, and a colleague tries to fetch the values back through the API. The secrets aren't in any response.

That is how vaults, the credential store in Claude Managed Agents, are designed. The secret fields you supply are write-only and are never returned in API responses. Five fields are covered: `token`, `access_token`, `refresh_token`, `client_secret` and `secret_value`. An export script built on API responses can't recover them, and asking the agent won't normally help, since vaulted credentials are never placed in the sandbox (the exception is a service that sends a credential back in its response). For staging, the colleague has to get the secret values from somewhere other than the vault and supply them again.